A federation rule for AWS STS tokens, part of Workload Identity Federation (WIF) for the Claude API, matches two things in the token. One is the audience that the workload passed to `GetWebIdentityToken`, such as `https://api.anthropic.com`. The other is the `sub` claim, which holds the calling role's ARN in the form `arn:aws:iam::<account>:role/<role-name>`. A rule's `match` block expresses both:

```json
"match": {
  "subject_prefix": "arn:aws:iam::123456789012:role/inference-worker",
  "audience": "https://api.anthropic.com"
}
```